**Whose header goes on the request when two Claude features are combined?**

Only one header is involved when a loop that postpones slow tool results also turns on something in beta, and it is the beta feature's own. The wait tool and the `status` field, which make up async tools on the Messages API, add none. Remove the beta feature and both the header and the beta method become unnecessary. With it present (server-side `fallbacks`, for instance, whose fallback models have their own rule for async tools), requests go through `client.beta.messages.create`.